**`display_name` on an RBAC Role**

`display_name` is the name of an RBAC Role in the Claude API's beta RBAC Roles API, available to Claude Enterprise organizations only. For a built-in role, it is Anthropic's name for the access that the role grants. Anthropic may change this name, so it is not a lasting reference. Store the role's `id` for that purpose.

```json
{
  "id": "rbac_role_016J8xVtKpDq3Wy9ZmN2hR4s",
  "display_name": "Project Editor"
}
```